**Worked example: Claude Tag coordinating a product launch**

A team runs a launch from one project channel that has many threads, and it has added Claude to that channel with Claude Tag.

**Starting point: untagged answers.** With automatic replies on, a developer asks "what did we decide about the API?" without tagging anyone. Claude finds the decision and answers. A designer follows with "how does that affect the mobile work?" and Claude connects the decision to that work. In the team's separate incident channel, Claude contributes in another way, reading the reports as they arrive, spotting a pattern and flagging it.

**The next need.** The launch lead wants more than one answer at a time. She decides on a standing responsibility, meaning a job in which Claude works toward a larger goal on its own, choosing what needs doing and acting on it across days or weeks without being asked each time.

**The handover.**

1. She documents the team's standard launch process.
2. She gives the process to Claude with automatic replies on, and Claude saves the job to the channel's notes.
3. Claude begins the coordination work. It follows where decisions land across the threads, keeps the trackers current, reminds owners as their dates get close, and flags items that have slipped.
4. Once the job works the way she wants, she opens the **Configure** link and adds it to the channel's instructions.

The last step matters because of precedence. In Claude Tag, instructions outrank memory, so the settled version of the job belongs in the instructions.